Searching, summarizing and analyzing hiring data from within Claude is the stated purpose of one entry in the Claude marketplace. That entry is BrightHire. Someone who wants Claude to work with hiring information can open its page at claude.com/marketplace/plugins/brighthire, where an option to add it to Claude appears beneath the name and the short description.